**I treat `span.outcome_evaluation_end` as "evaluation finished" in my Claude Managed Agents client, but more evaluation events keep coming afterward. Why?**

That event ends one evaluation cycle, and there can be several. In the beta session event stream, `span.outcome_evaluation_start` is emitted when an outcome evaluation cycle begins. `span.outcome_evaluation_end` is emitted when the cycle completes, and it carries the verdict along with aggregate token usage.

The verdict tells you whether to expect more. `needs_revision` means another evaluation cycle follows, which explains what you're seeing. The terminal verdicts are `satisfied`, `max_iterations_reached`, `failed` and `interrupted`, and no further evaluation cycles follow any of those four.